**How do I pass the edited file's path to an MCP tool from a hook?**

*I want a scanner on my MCP server to look at whatever file Claude Code just changed. The path differs every time, so how does it reach the tool?*

Use substitution in the `input` field of an MCP tool hook. String values there can contain `${path}` references into the hook's JSON input, and `"${tool_input.file_path}"` yields the file path from the triggering tool call. This configuration calls `security_scan` on `my_server` after each Write or Edit:

```json
{
  "hooks": {
    "PostToolUse": [
      {
        "matcher": "Write|Edit",
        "hooks": [
          {
            "type": "mcp_tool",
            "server": "my_server",
            "tool": "security_scan",
            "input": { "file_path": "${tool_input.file_path}" }
          }
        ]
      }
    ]
  }
}
```